A hobbyist building a board-game rules assistant wants a shell script to follow the agent live. The script cares about three things per event: what kind it is, what the agent said, and any error message. Digging these out of full event objects is tedious.

Anthropic's `ant` CLI can shape each event of a Claude Managed Agents (beta) session as it arrives. The `--transform` flag takes a GJSON path, a compact syntax for selecting fields, and `--format jsonl` prints one JSON object per line:

```sh
exec {stream}< <(ant beta:sessions:events stream --session-id "$SID" \
  --transform '{type,text:content.#(type=="text").text,err:error.message}' --format jsonl)
```

Every line is shaped into the fields `type`, `text` (from the content of type `text`) and `err` (from `error.message`). The `exec` wrapper keeps the stream on a file descriptor named by `$stream`, ready for a read loop. The loop pattern needs `ant` 2.14.1 or later, and `jq` to parse the lines.